A teacher who builds small tools for her online classes wants her in-meeting app to keep working when she splits students into small groups. She is unsure where to begin. The Zoom plugin, a partner-built Claude plugin in the anthropics/knowledge-work-plugins GitHub repository, has a starting point. Its zoom-apps-sdk skill includes an example guide titled "Breakout Room Integration", stored at `partner-built/zoom-plugin/skills/zoom-apps-sdk/examples/breakout-rooms.md`.

Breakout rooms are the separate rooms that a Zoom meeting can be divided into. The guide covers three jobs: detecting breakout rooms, tracking room changes and syncing state across rooms. Those match the teacher's needs, since her app must know which room a student is in, notice when the student moves, and share class-wide data. The guide also links to Zoom's own documentation at https://developers.zoom.us/docs/zoom-apps/guides/breakout-rooms/.